Dispatchers at a moving company argue about whether anyone ever switched Claude on or off specifically for their Slack channel. The company's developer already has the channel's `slch_` ID from a lookup and wants to see what is saved on that channel.

Get Slack Channel in the Claude Tag API (beta, Claude Enterprise organizations only) returns it. With the Enterprise Admin API key in the `ANTHROPIC_API_KEY` environment variable, the Python SDK call is:

```python
client = anthropic.Anthropic()

channel = client.beta.organization.claude_tag.slack_channels.retrieve(
    "slch_011CZkZmRt4vNq8sHbYw2KdX"
)

print(channel.settings.enabled)
```

The request leaves out `include_inherited`, so the response holds stored values only, and a setting that the channel inherits is `null` in the JSON. That suits the dispatchers' question about the channel's own setting. Whether Claude is actually on is a separate question, answered by reading what applies in the channel.